**A machine translation metric adapted to Claude summarization**

Machine translation produced a precision metric that also works, with adaptation, for summarization. Applied to a legal summary generated through the Claude API, it looks at n-grams (short sequences of words) and measures the precision with which they match the n-grams of reference summaries. Similar phrasing and similar terminology lead to a higher result. The metric is BLEU, and a developer can include BLEU scores when evaluating a legal summarization prompt. ROUGE scores, by contrast, focus primarily on recall and help assess content coverage.